# Troubleshooting: "Conversation not found" on a shared Claude chat link

**Applies to:** Claude Team and Enterprise organizations.

**Symptom:** A member opens the URL of a chat that a colleague shared and sees this message:

> "Conversation not found. The requested conversation either doesn't exist or you don't have permission to access it."

**What to check:** Find out whether the person who created the chat has been removed from the organization. After the creator's removal, this is the message that remaining members get when they try any of that person's shared chat URLs.

**Why it happens:** Removing a user from a Team or Enterprise organization ends the remaining members' access to that user's chats. Chat snapshots that the user shared with the organization are covered by the same rule, so a link that worked while its creator was a member stops working afterward.

**How to reach the content:** Ask the organization's Primary Owner. Any data export that the Primary Owner runs still includes the removed user's data, even though other members can no longer open the chats in Claude.

**Caveat for Enterprise:** In Enterprise organizations specifically, the removed user's data stays subject to any custom data retention settings that have been configured. Removal does not exempt the data from those settings, so the Primary Owner should take them into account when planning an export.